A data engineer at a shoe company has one sneaker sold in many sizes and colors, and needs to see how the parent item and each purchasable version are represented. He is preparing a catalog for the shopping agent in Anthropic's repository anthropics/commerce-agents.

The definitions are in `types.py` of the `shopping_agent` package. A product family record has `options` and `variants`, and the variants carry `option_values` and `variant_of`. The sneaker corresponds to the family record, and a particular size and color corresponds to one of its variants.

The same module also defines cart, orders, policies and disclosures, along with `ShoppingSessionContext` and `ShoppingSessionState`. For the mapping work itself, `docs/backends.md` covers how a catalog with options and variants is mapped onto `Product`.